"Has this add-on been shared?" is a question that Ingrid, an engineering manager at an architecture firm, currently answers by asking around in chat. She wants a weekly Go report that pulls the answer from the firm's Anthropic organization.

The fitting call is `client.Beta.Organization.Plugins.Shares.List`, a beta method in the Anthropic Go SDK (anthropic-sdk-go). Given the ID of an organization plugin, it lists that plugin's shares by calling GET /v1/organizations/plugins/{plugin_id}/shares.

```go
// params is an anthropic.BetaOrganizationPluginShareListParams
page, err := client.Beta.Organization.Plugins.Shares.List(ctx, pluginID, params)
```

What comes back is `*pagination.PageCursor[anthropic.BetaPluginShare]`, a page of share objects. Ingrid's report only reads, which matches what the resource offers: `List` is the sole method on plugin Shares, and the resource has no method for creating or deleting a share.